**Q: Our codebase and our design components have drifted apart over the years, and honestly nobody wants to audit it by hand. I heard Claude can check code against what's in Sketch. True?**

Yes, according to the Sketch listing on the Claude marketplace. The listing says that Sketch's MCP server, which is built in to the Sketch Mac app and connects Claude to your open documents, lets you explore designs and Libraries with Claude. Under that heading it names comparing code to components in Sketch and fixing inconsistencies, so the described use covers both spotting a mismatch and correcting it. To try it, have Sketch running with a document open, press **S** for the command bar, type "MCP" and choose "Start MCP Server". The server then runs locally on your device.